A procurement lead hears from a vendor's sales rep that liability is capped at "twelve months" and asks legal what dollar amount that comes to.

According to the saas-msa-review skill in the commercial-legal plugin of Anthropic's claude-for-legal repository, the phrase does not settle it. The cap base, meaning the fees the cap is measured from, could be fees paid in the 12 months preceding the claim, fees payable in the current 12-month period, fees over the last 12 months of usage, fees under the current order form, or total fees ever paid. The skill says these can differ by an order of magnitude. It therefore tells Claude to quote the contract's exact language and, when that language is ambiguous, to flag it this way:

```
Cap base is ambiguous — `[the quoted language]` — could mean [X] or [Y]. Confirm before signing.
```